**Approved spend limit increase requests in the Claude Compliance API**

*Q: A teammate asked for more usage credits last week and somebody said yes. I'd love to see who asked and what number got approved. Does the Claude Compliance API log that?*

It does. Query `GET /v1/compliance/activities` for the type `extra_usage_spend_limit_increase_request_approved`, which is recorded when a usage credit spend limit increase request is approved. These fields are useful:

- `requester_user_id`: the tagged ID of the member who requested the increase, e.g. "user_01HX...".
- `amount`: the approved spend limit, in minor units (e.g. cents).
- `spend_limit_id`: the member's spend limit that the approval created or updated.
- `spend_limit_increase_request_id`: the tagged ID of the request that was approved.

Each of the four is optional and can be null.